Aisha, a junior web developer, has working Zoom sign-in on an events site and now wonders where the access token should live. The Zoom plugin's authentication guide, in Anthropic's knowledge-work-plugins repository, gives two things to do and two to avoid. Tokens should be encrypted at rest, and web apps should use secure, httpOnly cookies:

```javascript
const encryptedToken = encrypt(accessToken, encryptionKey);
await db.tokens.save({ userId, encryptedToken });

res.cookie('zoom_token', accessToken, {
  httpOnly: true,
  secure: true,
  sameSite: 'strict',
  maxAge: 3600000
});
```

The guide marks these two patterns as bad:

```javascript
localStorage.setItem('zoom_token', token); // BAD
console.log('Token:', accessToken); // BAD
```

Aisha should therefore keep the token out of `localStorage` and remove any debugging line that prints it to the logs.